# Troubleshooting: a shared Claude chat link is missing something

A shared link in Claude opens a snapshot of the chat, so what a reader sees can differ from what you see in your own window.

**Symptom: the reader can't see your latest messages.**

Cause: those messages were sent after you shared the chat, and they stay private by default.

Fix: unshare the chat and share it again, which updates the snapshot to include the new messages.

1. Open the "Share" menu in the chat.
2. Click the visibility dropdown and switch it from "Public" to "Private". This disables the direct link.
3. Click "Share" in the chat's upper right corner, then click "Share" in the pop-out to create a shareable link.

Once the chat is shared again, anyone with the link can view the refreshed snapshot. On Team and Enterprise plans chats can't be shared publicly, and sharing is limited by default to members of the same organization.

**Symptom: the reader can't open the file you uploaded.**

Cause: this is expected behavior. Attached files are not included in a shared snapshot and remain private. The reader sees only the conversation and Claude's responses, so resharing won't add the file.

**Symptom: a link that worked earlier no longer opens the chat.**

Possible cause: the chat was unshared. Setting its visibility to "Private" turns the direct link off. Check the visibility dropdown in the chat's "Share" menu, and share the chat again if readers still need it.